To see how a model copes with game physics and mechanics, one team asks it to build a Minecraft clone. Latency, cost, and build errors are measured separately, through evaluations that span different types of app. Every new Claude model goes through those evaluations at Base44, the vibe-coding platform whose testing practice Anthropic's July 15, 2026 customer story describes.